A brief that must be built from twenty source files, a report that combines CRM data with three Slack channels, and a workflow that runs on a schedule all point to the same choice. The rule of thumb is that many inputs leading to a deliverable call for Claude Cowork. Claude in Microsoft 365, the add-in inside the Office apps, is aimed at in-place editing instead.